# The reach and limits of organization management in Terraform

The Anthropic Terraform provider manages an organization's structure through *organization resources*, each of which calls the Admin API. They fall into four families:

| Family | Resource types |
| --- | --- |
| Workspaces and members | `anthropic_workspace`, `anthropic_workspace_member` |
| Service accounts and federation | `anthropic_service_account`, `anthropic_workspace_service_account`, `anthropic_federation_issuer`, `anthropic_federation_rule`, `anthropic_federation_rule_workspace` |
| Encryption keys | `anthropic_external_key` |
| OpenTelemetry destinations | `anthropic_telemetry_destination` |

Other Admin API features, Developer API keys, invites and usage reports among them, are reached by calling that API directly. The complete catalog of resource types is larger than what the Claude Platform docs describe. It lives on the Terraform Registry under `anthropics/anthropic`, where each type has a page of arguments and attributes.

Some limits come from the API behind a resource. Membership is one: organization admins and billing members have a role in all workspaces, so requests to add or remove them are rejected. `anthropic_workspace_member` therefore serves roles such as user or developer, and destroying it takes the person out of the workspace.

Encryption keys are another. Attaching a key to a workspace can't be reversed, and the key configuration is deletable only while no workspace uses it, with archived workspaces counting as users. To have Terraform let go of the key, write a `removed` block containing `lifecycle { destroy = false }`.

Claude Tag in Slack, for a Claude Enterprise organization, stands apart. Its `anthropic_beta_claude_tag_*` resources call a beta API and require an Enterprise Admin API key, in a separate configuration or provider block pinned to the Enterprise organization. When other provider blocks share the configuration, each should set `profile`, since otherwise they can take that key from `ANTHROPIC_API_KEY`.